**Finding the ID of a deleted resource in the Anthropic Python SDK**

To learn which resource a delete call removed, read the field named after that resource. Version 2.21.0 (2026-12-14) of the Anthropic Python SDK started this pattern with `skill_id`, `message_batch_id`, `telemetry_destination_id` and similar fields. Claude Tag delete responses followed in 2.23.0 (2026-12-18), and more delete responses in 2.24.0 (2026-12-21). Webhook event data gained named IDs like `session_id` in 2.21.0 as well. What these releases deprecated was the plain `id`, and for webhooks `data.id`.